Going from an opening message to something finished enough to show other people is a skill that Claude Academy teaches directly. The focus is on collaborating with Claude on work that matters to the person doing it. Within the "Claude for personal use" collection, in its "Start here" group, the item that follows this path from first message to shareable result is Claude 101.